SEP-985, the Model Context Protocol (MCP) proposal of 2025-07-16, rested its argument on Section 5 of RFC 9728. That part of the RFC states: "A protected resource MAY use the WWW-Authenticate HTTP response header field, as discussed in RFC 9110, to return a URL to its protected resource metadata to the client." Because the keyword is MAY, SEP-985 concluded that MCP, which then required the header on 401 responses, could become more flexible without breaking RFC compliance. SEP-985 is Final and historical; the current MCP specification governs requirements.